The `nda-review` skill in Anthropic's claude-for-legal commercial-legal plugin has Claude work out which side the company is on before applying the team's playbook to a non-disclosure agreement. When the counterparty is a vendor or partner evaluating the company's product, the company is sales-side. When the company is evaluating the counterparty's product, it is purchasing-side. Mutual NDAs also have a side, determined by whose paper it is and which direction the evaluation runs. Claude is told to ask when the side isn't obvious.